**Q: What goes at the top of the science teacher plan that Anthropic's k12-lesson-differentiation skill produces?**

The science reference file of the `k12-lesson-differentiation` skill, in the GitHub repository anthropics/k12-teacher-skills, gives a template for one integrated teacher lesson plan. Its header carries the Performance Expectation (PE, the standard the lesson targets) quoted verbatim, the grade, the duration in minutes, and the anchoring phenomenon in one sentence. Below those comes a learner-needs line. When the teacher gave no specific needs, it reads "UDL defaults applied — CER sentence supports and vocabulary support across all tiers." UDL stands for Universal Design for Learning, and CER for Claim, Evidence, Reasoning. If the teacher did specify learner needs, the line describes those instead.